**Glossary: terms for comparing Claude effort levels**

**Effort.** The Claude API setting that decides how many tokens Claude spends on a response.

**Effort level.** The string that selects an amount of effort. Anthropic's comparison example uses five: `"low"`, `"medium"`, `"high"`, `"xhigh"` and `"max"`. Any value that the chosen model lacks has to be dropped from the comparison.

**`output_config`.** The argument of `client.messages.create` in the Anthropic Python SDK that carries the level, under the key `effort`. A request at the fourth level passes `output_config={"effort": "xhigh"}`.

**Effort sweep.** A test that answers the question "which level suits this request?" One prompt goes out once per level, and the developer compares token counts and response time.

**Output tokens.** The count found at `response.usage.output_tokens` on a Messages API response.

**Thinking tokens.** The tokens that Claude spent thinking, reported as `thinking_tokens` on `response.usage.output_tokens_details`. Anthropic's sweep guards against a missing details object:

```python
details = response.usage.output_tokens_details
thinking = details.thinking_tokens if details else 0
```

**Visible reply.** The answer that the user reads. In Anthropic's sweep on Claude Opus 5.5 it measured about 400–480 tokens at all five levels, since the prompt fixed its length. Thinking accounted for the differences between levels.

**ZDR (zero data retention).** Comparing effort levels is ZDR eligible, and restrictions apply to Covered Models.

**Supported platforms.** Status is stable on seven: Claude API, Claude Platform on AWS, Amazon Bedrock, Amazon Bedrock (bedrock-runtime), Claude Models on Google Cloud (Anthropic managed), Claude Models on Google Cloud (Google managed) and Microsoft Foundry.